A runner unit can stay down even with `Restart=always` in a Claude Code self-hosted environment (public beta, Team and Enterprise plans). By default, five starts within 10 seconds cause systemd to give up restarting it, because the unit has hit its start rate limit. There are two ways back: let the limit's interval pass and then start the unit, or run `systemctl reset-failed` and then start the unit.